Claude user profiles, the end-customer records at `/v1/user_profiles` on the Claude API, are created per company whenever the customer is a company. The people who work at that company do not get profiles of their own. You register the company once, keep its `uprof_` ID on the company's record, and send that same ID in the `anthropic-user-profile-id` header whichever employee triggered the request.